`source.zoom.us` is the CDN domain for the Zoom Video SDK for Web, and some networks and ad blockers can block it. For flaky loads, the Zoom plugin's `video-sdk/web` skill for Claude advises allowlisting the domain first. A mirror or self-hosted fallback should be considered only if it is permitted for the use case and versions can be kept in sync. Its example downloads the script and loads the local copy:

```bash
curl "https://source.zoom.us/videosdk/zoom-video-2.3.12.min.js" -o public/js/zoom-video-sdk.min.js
```

```html
<script src="js/zoom-video-sdk.min.js"></script>
```